**Q: Before I wire this up: the Files API metadata object reports a file's size as `size_bytes` rather than `size`, right? What else is on it?**

Right. According to the CLAUDE.md of the Skills cookbook in anthropics/claude-cookbooks, file size is read from `size_bytes`, and using `size` raises `'FileMetadata' object has no attribute 'size'`.

The `FileMetadata` object, which `client.files.retrieve_metadata(file_id)` returns, has eight fields: `id`, `filename`, `size_bytes`, `mime_type`, `created_at`, `type`, `downloadable` and `expires_at`. The cookbook prints a file's size this way:

```python
metadata = client.files.retrieve_metadata(file_id)
print(f"Size: {metadata.size_bytes} bytes")
```